Niko Grupen, Head of Applied AI at the legal AI company Harvey, spoke about Anthropic's support during Harvey's deployment of Claude. "Working with the Anthropic team has been a real delight. We've had support from day one—from leadership all the way to the implementation team," he said. The remarks appear in Anthropic's customer case study on Harvey.